On the choice of interface, the Meeting SDK iOS Guide in the partner-built Zoom plugin (GitHub repository anthropics/knowledge-work-plugins) gives this advice: "Move to custom UI only where UX requires it." The guide covers both a default UI and a custom UI for Zoom's iOS Meeting SDK, treats the default UI as the starting point, and makes a user experience (UX) requirement the condition for switching.